A media company's developer maintains an internal transcript search tool. His Enterprise Frontier Safeguards (EFS, in beta) application page in Anthropic's Verification Portal now shows good news, but he sees no way to accept the program's terms.

Two approval states look alike, and the button tells them apart. **Approved** with **Finish setup** means the company proceeds to the setup step. **You're approved** with **Set up organizations**, which is what he sees, means that the EFS terms aren't open to his company.

He still has options. Where Legacy zero data retention (Legacy ZDR) applies, the company can get the data retention exemption during setup. That exemption lets an internal-use organization without HIPAA readiness use supported Covered Models, the models that require data retention, under Legacy ZDR. For EFS itself, he clicks **Contact support**.